Tidying up seems like the obvious first move for a recipe-scaling service that sells to bakeries from two separate Anthropic organizations. Its developer wants to join them in the Verification Portal so that one signature covers both before bakeries are offered zero data retention (ZDR).

That step deserves a decision first, because the company can't undo a link between organizations by itself. For organizations that aren't linked yet, there are two routes:

- **Keep them separate.** An admin accepts the ZDR terms in each organization.
- **Link them.** The company checks for reasons to wait, links the organizations at https://portal.anthropic.com/linked-accounts, and accepts once.

For linked organizations, the single acceptance happens in an organization on the Claude API. It covers every linked organization set to **Customer use**, apart from HIPAA-ready ones. If the bakery service wants its two organizations to stay independent, accepting twice leaves them unlinked.